A data engineer looks up an Ethereum asset, sees the chain name come back in capitals, and is unsure which spelling to use in the next lookup and in the call that creates an aggregation rule.

The TRES Finance GraphQL API uses different casing for platform names depending on where they appear. The tres-rollup-rules skill in the TRES Finance plugin for Claude Code sets out three cases.

Query filters use lowercase:

```graphql
asset(platform: "ethereum")
```

Mutation inputs use the uppercase enum. When creating a rollup rule, which consolidates repetitive sub-transactions per day or month, the input is `rule.platform: ETHEREUM`.

Query return values are uppercase too. A platform value read from a result therefore already matches the casing that a mutation input needs, while a query filter takes the lowercase form.